**What goes in the last URL segment when deleting a plugin's installation setting, and does it change the outcome?**

That segment, `{target}`, decides which setting is removed. An installation setting controls who can use an organization-owned plugin, and the Claude Enterprise Plugins API removes one with `DELETE /v1/organizations/plugins/{plugin_id}/installation_settings/{target}` and the `write:plugins` scope.

Pass the literal `organization` to remove the plugin's own organization-wide setting. Pass a group's ID, which starts with `rbac_group_`, to remove that group's setting. The group's members then fall back to the organization-wide value, or to the setting of another group they belong to. Any other value returns `400`. Member-owned plugins have shares instead of installation settings and return `404` from this endpoint.